**Detecting that the newest Plugin version is not yet served**

When someone saves a Plugin version in claude.ai and it is waiting for its content scan, the newest version is not the one members are being served. Claude Enterprise organizations can detect this state, and any other in which the newest version is not the served version, through the Plugins API. Compare two IDs on the `BetaPlugin` object: during such a period `served_version_id` holds a different value from `latest_version_id`.